**Q: Which scopes should my app request for the Zoom SCIM2 calls? Is there one that covers everything?**

Look the scopes up call by call instead of assuming a single one. The SCIM2 reference in the Zoom Plugin for Claude, part of Anthropic's knowledge-work-plugins repository, notes that Zoom scope names are defined per operation and frequently use granular names. Its endpoint tables give methods, paths, summaries and operation IDs, not scopes. The advice it gives is to check the Zoom API Hub page for each operation to get the exact scopes before implementation. If your app lists users with `userSCIM2List` and creates groups with `groupScim2Create`, for instance, check both operation pages.